An automatic restart of Claude Code in an SSH session, with the turn continuing afterwards, became Claude Desktop's usual response to one signal in v18.19841.1, released 2026-12-01. The case involved an organization's launcher that stays running, and the signal was that launcher exiting with code 137 after Claude Code had begun to run. Because the app reads 137 as Claude Code being killed, launcher authors should reserve that code for this situation alone.